A ski resort's lift-pass team wants its agents to reach a booking tool without surprises halfway through the setup, so the administrator drafts a readiness checklist first. The agents run on a self-hosted Claude Managed Agents deployment, the tool is on an MCP server, and Keycloak will be the authorization server that accepts the workload authorization grants the deployment signs.

Four items belong on the checklist:

- Keycloak is at an `https` URL with no redirect.
- The clocks on Keycloak and on the deployment's servers differ by less than 30 seconds.
- The administrator has the deployment's issuer URL and its key set file.
- The administrator has the MCP server's exact URL and its scope names.

The clock item matters later as well. If a call that must work gets an `answer` of `invalid_client` or `invalid_grant` during testing, the clocks can be the cause.